Archive Tunnel Certificate, a beta endpoint of the Claude Admin API, removes a certificate from the set of certificates that Anthropic trusts for a given MCP tunnel. Archiving is not deletion: the certificate record is retained after the call, and only the trust is withdrawn. The route is `POST /v1/organizations/tunnels/{tunnel_id}/certificates/{certificate_id}/archive`. It is deprecated in favor of `/v1/tunnels` on the Claude API and will be removed after a migration window.